No retry loop has to appear in application code for a refused Claude request to be answered by a different model. The developer writes a list of backup models, attaches it once to the SDK client, and lets the SDK move down that list whenever a refusal comes back. This arrangement is called client-side fallback. It is currently in beta, and it is built as SDK middleware: code that wraps every request passing through the client.